**Checking MCP connections and token use in Claude Code**

To find out how many tokens each loaded MCP tool takes up in a Claude Code session, run `/context all`. To see whether each MCP server is connected, run `/mcp`. Servers that are not in active use can be disconnected. A dropped connection to a remote MCP server is something Claude Code handles itself, by reconnecting automatically.